# Worked example: following a notification dot in Claude for Government

Dana owns an organization in Claude for Government. She went through the Readiness page of the organization admin portal once, at initial setup, which is the normal pattern. One morning the **Settings** menu shows a notification dot. The dot tells her that a required step is unfinished, so she returns to Readiness.

**The product check.** She finds **Enable a product** unfinished. This means that no Claude product, such as Claude Desktop, Claude Code, or Claude for Microsoft 365, is enabled for her organization, and with nothing enabled no client application can start. Either Dana or her tenant administrator can clear this check on the Config page. Dana goes there and enables Claude Desktop.

**The remaining steps.** A colleague, Luis, reports that he still can't use Claude. Dana remembers that Readiness puts the first unfinished required step up front and lists the other unfinished steps under **Also review**, each with a reason. Those deserve a look whenever members are blocked, so she reads all the unfinished steps on the page.

**The member check.** Among them is **Assign seat tiers to members**, which signals that an active member has no seat tier. Without one, a member cannot use Claude. Dana opens the Users page and sees **Unassigned** shown for Luis, the label for a member without a seat. An owner can clear this check only when a seat is free. One is, so she assigns Luis a seat tier.